The speed of a fallback attempt on the Claude API, meaning an attempt in which another model takes over a refused request, follows defined rules. A developer using fast mode needs those rules, along with the settings to use, which are given for each way of falling back. Both appear in Claude Platform's reference under the title Fallback with fast mode.